**Q: Is the Taktile plugin for Claude basically a link between Claude and the Taktile workspace my team already has?**

Yes, that is what it is. The Taktile plugin in the Claude marketplace is a connector, and its listing says it "brings your Taktile workspace into Claude." The listing sums up the purpose as "Build, test, and explain automated decisions in Taktile." Taktile describes itself as an AI decision platform for financial services, and the connector lets you work on the automated decisions in your workspace from within Claude. The marketplace page offers an "Add to Claude" link, which opens in a new tab.